**`search_threads` in the contract-review skill**

`search_threads` is the Gmail MCP connector tool that the contract-review skill of Anthropic's Small Business plugin tells Claude to call when looking for contract emails. The skill pairs it with a query aimed at recent emails that carry attachments:

```
Query: "has:attachment (contract OR agreement OR NDA OR MSA OR SOW) newer_than:14d"
```

The query requires an attachment, accepts any one of five terms (contract, agreement, NDA, MSA or SOW), and limits results by age with `newer_than:14d`.